An exam-grading service on Claude Sonnet 4.6 reads its model settings from a config file, and every setting is copied into each request, including randomness values nobody ever changed. After the switch to Claude Sonnet 5.6, the production service gets 400 errors, while a test script pinned to an older API version still works.

The culprits are the sampling parameters `temperature`, `top_p` and `top_k`. Claude Sonnet 5.6 returns a 400 error when any of them is present in the request body, even at its default value. API versions before `2026-10-21` are more lenient: they fail only on a non-default value, or when `temperature` and `top_p` are sent together. That difference explains the passing script.

Code from Claude Sonnet 4.6, Sonnet 4.5, Sonnet 4 or Haiku 4.5 should remove all three fields and describe the desired grading style in the prompt.